Ingrid leads a small product team and wants to see what an interactive chart or map inside a Claude conversation feels like before she approves a project. She has no server online and doesn't want to set up a public address or a tunnel just for a look.

Such interfaces are MCP Apps, interactive UI that an MCP server renders in the conversation, and she can try one with nothing to host. The MCP Apps SDK has finished example servers. Ingrid or one of her developers can run an example locally in Claude Desktop, connecting it through the desktop app's configuration file.

This differs from adding a server by its URL, where Claude connects from Anthropic's infrastructure over the internet and can't reach `localhost`. Claude Code isn't an alternative for the preview, since it calls tools as text and doesn't render the UI.